**Q: I dropped handshake support from my stdio MCP server. Old clients will notice and upgrade themselves, right? And what error code will they see?**

They won't upgrade: legacy Model Context Protocol clients (revision `2025-11-25` or earlier, which open with `initialize`) have no fall-forward mechanism, so they fail against a modern-only server on `2026-07-28` or later. On stdio, your server rejects `initialize` with a JSON-RPC error, and the exact code is implementation-defined, since `initialize` is an unknown method and the request also lacks the required `_meta` fields. Your server SHOULD name the protocol versions it supports in that error, because the message may be the only diagnostic the client can show its user.